**Making Claude Code treat an alias like the real model**

Suppose an LLM gateway exposes a Claude model under a name of its own. Claude Code sees an ID it doesn't recognize, so it doesn't assume the capabilities of the model that actually answers. To fix that, the gateway operator pairs the model's Anthropic ID with the gateway's alias in the settings handed out to developers. The change lives on the client and works for any connection method. The place for this mapping is a `modelOverrides` entry.